**Briefing: Data Studio Skills - Automations.app**

Data Studio Skills - Automations.app is a plugin listed in the Claude marketplace. Its listing describes its purpose as building and auditing dashboards in Google Data Studio, the product formerly called Looker Studio. The skills it offers cover GA4, Search Console, Google Sheets, BigQuery, calculated fields, blends, filters, and secure report sharing.

Three of the included skills deal with what a dashboard is meant to show and where its numbers come from.

**Purpose and layout.** The `data-studio-dashboard-brief` skill plans a Data Studio or Looker Studio dashboard for a real business decision. It chooses the KPIs (key performance indicators) and specifies the layout of the report.

**The BigQuery source.** A report that draws on BigQuery is the concern of `data-studio-bigquery-source`. This skill plans a scoped source for Data Studio, which can take one of three forms: a table, a view, or a custom query. Before the source is used, the skill audits IAM (identity and access management) and estimates what the query will cost.

**Formulas.** Calculated fields are the job of `data-studio-calculated-fields`, which both writes them and validates them. The listing names four uses for these fields: KPIs, weighted ratios, CASE groups, and null-aware comparisons, meaning comparisons that account for missing values.

KPIs appear in two of these descriptions, in different roles. The dashboard brief skill decides which KPIs a report should carry, and the calculated fields skill writes and checks the Data Studio formulas for KPIs.